**Q: First deploy of the Long-Horizon Coding Agent demo complains about a missing SSM parameter under `/cdk-bootstrap`. Fix?**

CDK has not been bootstrapped for your account and region yet. LEARNINGS.md in anthropics/riv2025-long-horizon-coding-agent-demo records that the project's first CDK deploy to a new AWS account failed with this error:

```
SSM parameter /cdk-bootstrap/hnb659fds/version not found in <REGION>
```

The fix is to bootstrap CDK for the account and region combination before the first deploy:

```bash
cdk bootstrap aws://<ACCOUNT_ID>/<REGION>
```

Here `<ACCOUNT_ID>` is your 12-digit AWS account number and `<REGION>` is your target AWS region, such as `us-east-1`. After bootstrapping, the project's CDK infrastructure is deployed with `make deploy-infra`.